**Getting plain, sequential output from Claude Code**

Someone who wants the Claude Code CLI to print text that reads from one line to the next, without visual embellishments, can have it behave like a basic terminal program. In that form, Claude Code keeps its output plain and adds labels and cues to it. The feature that produces this is called screen reader mode, and it exists in version 2.1.181 of Claude Code and newer releases.